`session_id` is the only path parameter of Delete Session, the beta Claude API endpoint that permanently deletes a Managed Agents session. It is a string, and it tells the API which session to delete. The value replaces the placeholder in `DELETE /v1/sessions/{session_id}`. For the session ID `sesn_011CZkZAtmR3yMPDzynEDxu7`, the request line becomes:

```
DELETE /v1/sessions/sesn_011CZkZAtmR3yMPDzynEDxu7
```